**Q: Can I point the MCP Filesystem Server at more folders? I figure it's sandboxed, so I might just give it my whole home directory.**

Adding folders is fine, but don't count on reduced privileges. In Claude Desktop's `claude_desktop_config.json`, the arguments after the package name are the directories that the Filesystem Server, a local Model Context Protocol (MCP) server, is allowed to access. You can change them or add more:

```json
"args": [
  "-y",
  "@modelcontextprotocol/server-filesystem@2.4.1",
  "/Users/username/Desktop",
  "/Users/username/Downloads"
]
```

The server runs with your user account permissions, so it can perform any file operation that you could perform manually. Grant access only to directories you're comfortable with Claude reading and modifying, and judge your home directory by that test.